**Q: My service keeps a stream open for every Managed Agents session just to find out when something changes. Is there a push option, or am I stuck with streaming or polling?**

There is a push option: Managed Agents webhooks. You register an HTTPS endpoint that you run, and Anthropic sends a POST request to it when a Managed Agents resource, such as a session or a vault credential, changes state. Webhooks are an alternative both to holding a server-sent events (SSE) stream open and to polling the API on a timer. Your service can sit idle until a notification such as `session.status_idled` arrives, then look up the session and act on it. Each delivery is HMAC-signed, so your handler can confirm that the request came from Anthropic.